A developer setting up a Zoom app for her company's sales team has picked the calls she needs: one to list call lists and another to add prospects. Now she must decide which permissions the app should request, and she wonders whether one broad permission would cover both.

Those permissions are called scopes. According to the Auto Dialer reference in the Zoom plugin for Claude (in anthropics/knowledge-work-plugins), scope names in the Zoom Auto Dialer API are defined per operation and frequently use granular names. She therefore cannot assume that the scope for `ListCallLists` also covers `CreateProspect`.

The reference's tables give methods, paths, summaries and operation IDs, not scopes. It advises checking the Zoom API Hub operation page for the exact scopes before implementation, so she looks up each of her two operations there first.